A customer who sends text specs without a drawing receives a budgetary estimate, with nothing in the document about the method behind it. Internally the same price is marked ROM on the cost-basis sheet, and it is never a firm quote; even an override leaves it non-firm. This situation is known as path A in the quote-build skill, which handles make-to-order pricing in Anthropic's Claude for Manufacturing plugin.